Marcus, a game studio's build engineer, has the plugin-dev toolkit and wonders what he must say for Claude Code to bring in its guidance on building reusable shortcuts.

The relevant piece is plugin-dev's command-development skill, which covers slash commands. Claude Code activates it on ordinary requests. It triggers when a user asks to "create a slash command", "add a command", "write a custom command" or "define command arguments". It also triggers on questions about "command frontmatter", YAML configuration or "bash execution in commands". Further triggers are needing to "organize commands" or use namespacing, wanting commands with file references, and needing command development best practices. Marcus can simply ask Claude Code to "create a slash command" for his build, since that phrase is one of the listed triggers.